**Q: What does my MCP client do at the registration step if it isn't using a Client ID Metadata Document?**

Two other paths exist in the Model Context Protocol (MCP) authorization flow for HTTP-based transports, specification version 2026-07-28. With Dynamic Client Registration, the client sends `POST /register` to the authorization server and receives client credentials in response. With pre-registration, the client simply uses its existing `client_id`. Dynamic Client Registration (RFC 7591) is deprecated: clients and authorization servers MAY support it, and it is retained for backwards compatibility with authorization servers that do not support Client ID Metadata Documents. On either path, the step happens after the client has fetched the authorization server's metadata.